Weeks after a customized run produced an unusually good set list, a developer at a DJ playlist service wanted to know which agent configuration it had started from. Claude Managed Agents (beta) reports that link when a session is created. A session built with per-session changes uses an `agent` object of `type: "agent_with_overrides"`, in which `id` names the base agent. The `version` field is optional; leaving it out selects the agent's latest version. This Python call names version 1 explicitly:

```python
session = client.beta.sessions.create(
    agent={
        "type": "agent_with_overrides",
        "id": agent.id,
        "version": 1,
        "system": None,
    },
    environment_id=environment.id,
)
print(session.agent.id, session.agent.version)
```

Although the response's `agent` object shows the configuration after the overrides, its `id` and `version` continue to identify the agent and version that the overrides were applied to. Those two values trace the session back to its base agent.